**Troubleshooting custom artifacts in Claude**

A custom artifact is an interactive page, such as a tracker or intake form, that Claude builds from scratch for your request.

**We have to reload the page to see what a teammate just changed.**
Seeing each other's changes as they happen is something you request. Ask Claude in the conversation to make the shared artifact show teammates' changes without reloading.

**A coworker can't find my artifact on Explore.**
Explore is a beta page, on the web and in the desktop app, where coworkers browse shared artifacts. On Team and Enterprise plans, artifacts shared with everyone in the organization may be listed there. Open Share and look at Show on Explore. When that option is turned off, the artifact stays off the page and coworkers need the link to find it, so send them the link. If your concern is the opposite and you don't want a listing, turning off Show on Explore is the fix.

**My exported HTML file doesn't save anything, and the Claude features do nothing.**
This is expected. Choosing Export in the artifact's title menu and picking HTML gives you a file, but three kinds of parts stop working in that copy: those that save entries, those that use Claude, and those that use connected tools such as Google Calendar or Asana.

**I have an artifact from a chat before September 16, 2026. Is it broken now?**
No. Artifacts created in a chat before that date continue to work, and links you published for them still open. The Help Center explains how to share or unpublish one.